In a greeting-card writing app on `claude-opus-5-5`, a refused request shows a "Try another writer" button that users may tap seconds later, twice, or after lunch. The developer wants to know how long the saved token behind the button stays good.

It's a fallback credit token (beta), found in `stop_details.fallback_credit_token`, and it avoids paying to cache the conversation twice on the retry. Three limits apply:

- **Lifetime:** 5 minutes from the refusal. Past that, the result is a 400 error or the reason `expired`.
- **Scope:** on the Claude API, the organization and workspace that got the refusal. Elsewhere, the result is a 400 error, `wrong_organization` or `wrong_workspace`.
- **Uses:** any number within the lifetime, but 1 for a token from a message thread. At the limit, it's a 400 error or `expired`.

Outside threads, a double tap is within the limits. The after-lunch tap isn't.